Every internal tool at Priya's game studio already sits behind one ingress that handles HTTPS. She wants to add single sign-on for Claude Code users without maintaining a separate Docker Compose stack.

Claude apps gateway, the self-hosted service between Claude Code clients and a model provider, doesn't need Compose. An operator with a TLS-terminating ingress can run the binary directly:

```bash
claude gateway --config gateway.yaml
```

In `gateway.yaml`, Priya sets `public_url` to the ingress origin and binds `listen` to a loopback or cluster-internal address:

```yaml
listen:
  host: 127.0.0.1
  port: 8080
  public_url: https://claude-gateway.internal.example.com
```

The gateway still needs its PostgreSQL database, and its hostname must resolve to private addresses or `/login` refuses it. The server requires Claude Code v2.1.195 or later and runs only on the native Linux binary. macOS works for local development, and Windows isn't supported as a server platform.